Halving the token bill for Claude Sonnet 5 is possible by sending the work through the Batch API, where input and output are each discounted 50%. As an example, one million input tokens plus one million output tokens cost $12 at base rates, made up of $2 for input and $10 for output. The same volume submitted to Claude Sonnet 5 as Batch API requests costs $6.